Three situations decide which MCP tunnel the setup component's `setup init` command works with on Claude Platform (research preview). On a first run with no ID given, a tunnel is created. On a later run with no ID given, the ID saved in the output is picked up again. And when you already have a tunnel, you attach to it by passing its `tnl_...` identifier, either in the `TUNNEL_ID` environment variable or with the `--tunnel-id` flag.